**How the Claude Academy course "AI Capabilities and Limitations" is organized**

"AI Capabilities and Limitations" is a course in Claude Academy. It contains 13 lessons, and after them come a Course Quiz and a completion badge. The lessons fall into an opening section, four core topic sections and a closing section.

The opening section is called "Getting started" and holds three lessons. In order, they are "Intro to AI Capabilities and Limitations", "What We Mean by AI" and "How AI Gets Its Character".

Four core sections follow, and each is devoted to one topic: Next Token Prediction, Knowledge, Working Memory and Steerability. All four share the same two-part pattern. The first lesson carries the name of the topic, and the second is a "Try It Out" lesson on that topic. The Steerability section, for example, consists of the lesson "Steerability" and the lesson "Try It Out: Steerability". Four sections of two lessons each account for eight of the 13 lessons.

The closing section is titled "Putting it all together and next steps". Its lessons are "When Properties Collide" and "Next Steps".

Adding the parts gives the full count: three introductory lessons, eight lessons in the core sections and two closing lessons make 13. The Course Quiz and the completion badge are listed after those lessons and are not part of that number.